**Q: Claude is being blocked from a file that has none of the labels we listed. I thought only listed labels got blocked, so is this a bug?**

It's expected behavior. Once you set a `sensitivityLabels` list of Microsoft Purview labels on Claude Desktop's local Microsoft 365 connector, the connector also blocks any item it checks whose label it can't read, such as a password-encrypted file. A block on content with no listed label means the connector couldn't read that item's label.

To find the reason, open the connector's log, `mcp-server-office365-builtin.log`, in Claude Desktop's logs directory. Find the `read_blocked_by_sensitivity_label` line for a file or the `mail_blocked_by_sensitivity_label` line for an email. The line's `code` names the cause. Separately, all OneNote, Loop, and Whiteboard items are blocked whenever a list is set.